`sandbox.bwrapPath`, `sandbox.socatPath` and `parentSettingsBehavior` are administrator-facing settings that Claude Code gained in version 2.1.133. The first two are managed settings for Linux and WSL that specify custom locations for the bubblewrap and socat binaries. The third is an admin-tier key that lets admins opt the SDK's `managedSettings`, known as the parent tier, into the policy merge. It accepts one of two values:

```
'first-wins' | 'merge'
```